**Why would I contact Anthropic twice for a single storage incident?**

*Drafting a runbook for our Enterprise Frontier Safeguards (EFS, beta) Amazon S3 bucket. One notification seems sufficient to me.*

Repairing your side doesn't complete the fix. Once you restore a customer-owned bucket, Anthropic has to run a recovery, and that recovery isn't guaranteed to succeed. Your runbook needs these steps:

1. Restore the bucket as soon as you can.
2. If Anthropic can't write to it for more than about an hour, tell your Anthropic account team at once.
3. Tell them again when the bucket works.

On Claude Platform on AWS, report the failure as soon as you notice it, because the time before unrecovered Sealed Safety Data is deleted can be shorter than Claude Platform's roughly 72 hours.